A help desk lead at a retailer got tickets from some employees about a configuration warning in Claude Desktop, while colleagues with the same settings saw nothing.

The difference was the app version. The warning concerned three managed configuration keys: `coworkTabEnabled`, `chatTabEnabled` and `chatAdvancedFileAnalysisEnabled`. Claude Desktop v5.11492.0 (2026-11-12) and later showed users no in-app warning for them. Versions 4.16336.0 to 5.1231.2 could still show it from November 17, 2026, while one of the keys was still set.

Updating the affected machines to v5.11492.0 or later stopped the tickets. The absence of a warning did not mean that the keys were gone from the configuration. Logs and the diagnostic report still listed them, so those were the places where the help desk could check whether a device still had one set.